# Questions and answers: what a Claude Code SessionStart hook receives

Claude Code passes JSON context to a `SessionStart` hook whenever a session starts or resumes.

**Which fields are specific to this event?**
Beyond the common input fields, the hook receives `source`. Three more are optional: `model`, `agent_type`, and `session_title`.

**How can one script tell a new session from a compaction?**
It reads `source`, which records how the session started. The possible values mirror the event's matcher: `"startup"`, `"resume"`, `"clear"`, `"compact"`, and `"fork"`.

**Can the hook learn which agent is running?**
Yes, when Claude Code was started with `claude --agent <name>`. The agent name then arrives in `agent_type`.

**My session has a title, yet `session_title` is absent. Why?**
That field carries only a custom title. A session you haven't named can still have a generated title, which isn't custom and is left out. Custom titles come from actions such as `--name`, `/rename`, a hook's `sessionTitle` output, or `renameSession()` in the Agent SDK.

**What is `session_title` good for?**
A hook that emits `sessionTitle` can inspect it first and avoid replacing a custom title that already exists.

**Can the hook tell how old and how large a resumed conversation is?**
It can in Claude Code v2.1.251 or later, provided `source` is `"resume"` or `"fork"` and the transcript holds at least one response from Claude. Age comes from `seconds_since_last_response`, measured in wall-clock seconds since the resumed transcript's last response, so a session resumed 90 minutes later shows `5400`. Size comes from `context_tokens`, the count of tokens that the resumed session's first request re-sends as its prompt.